# How to request a consistency proof from the Access Transparency log

The transparency log is an append-only, signed record of an organization's Access Transparency events, read through Anthropic's Compliance API. It is in beta and is part of Access Transparency, which is available to eligible customers. A checkpoint is the short signed statement that commits to every entry so far, and a consistency proof shows that the newest checkpoint extends an older one.

**1. Save each checkpoint you receive.** The Compliance API never serves historical checkpoints, so the earlier side of the comparison has to come from your own storage.

**2. Read the tree size from the saved checkpoint.** That integer becomes the required `from` parameter of `GET /v1/compliance/transparency_log/consistency?from={size}`. The endpoint also accepts an optional string parameter, `organization_id`.

**3. Send the request.** For a saved checkpoint with tree size 1180:

```bash
curl --fail-with-body -sS -G \
  "https://api.anthropic.com/v1/compliance/transparency_log/consistency" \
  --data-urlencode "from=1180" \
  -H "x-api-key: $ANTHROPIC_COMPLIANCE_ACCESS_KEY" \
  -H "anthropic-version: 2026-10-21"
```

**4. Read the three response fields.**

| Field | What it holds |
| --- | --- |
| `type` | The constant `transparency_log_consistency_proof` |
| `hashes` | An array of base64 proof hashes, ordered as RFC 9162 specifies |
| `checkpoint` | The latest signed checkpoint, including its tree size |

The request names only the starting point of the proof. Its end point is always the most recently published checkpoint, which arrives in the `checkpoint` field, and that is the value to check `hashes` against.